A landscaper writes to Claude in a worried mood: his ads brought in only a few calls this week, and each one cost much more than normal. He wants to know whether something broke.

For this kind of one-week spike, the ad-manager skill in Anthropic's Small Business plugin models an answer that puts the number in context before anything is changed. Its example begins:

```
Cost per lead was USD 89 this week against a USD 54 average — but that's 6 leads on
a rainy week, which is inside normal swing for this account. Nothing to do
yet.
```

The pattern has four parts. It sets the week against the account's average, points out how few leads the figure rests on and what was going on that week, labels it normal swing, and takes no action yet. The figures are illustrative.